**Q: Claude Cookbook is free, and the examples in it are real code I can run, right?**

Right on both counts. Claude Cookbook is a free, open library of practical guides and runnable examples for building with Claude. Anthropic describes each one as a complete, working build that shows exactly how something is done, end to end, in code you can run and adapt. The authors are Anthropic's Applied AI team along with community contributors. The library is also the basis for Cooking with Claude, Anthropic's series of live sessions in which the authors walk through a build and take questions in real time.